**A server with no public address**

A university library runs its catalog tools as an MCP server on a campus machine that can't be reached from the internet. A developer wants Claude to use those tools in a research assistant. His first idea is to set up port forwarding and a public reverse proxy, which he would then have to maintain.

MCP tunnels on Claude Platform are the feature for this layout. A tunnel connects Claude to MCP servers inside your private network over an outbound-only connection: the connection is opened from within the network going out, and no inbound ports are opened. The catalog server stays where it is on the campus network, and the port-forwarding plan can be dropped, since nothing needs to accept incoming connections from outside.